**Q: If Claude Cowork has already gathered all the evidence for a performance review, shouldn't I just have it pick the rating as well?**

The recommended approach is to keep the rating for yourself and say so in the prompt. An instruction like "Flag where I need to add my own judgment; do not write the rating" tells Claude where its job ends. In Claude Cowork, the draft then gathers the evidence about each report's work, organizes it, and stops there. The judgment calls, including the rating, stay with you as the manager. The first half of that instruction also gets you markers in the draft showing the places that need your own assessment.